**Claude Sonnet 4.6: added checklist items for Claude Sonnet 5.6**

Claude Sonnet 4.6 code on the Messages API adds these steps to those that every migration to Claude Sonnet 5.6 shares:

- Replace thinking budgets, forced tool use, and any advisor the model rejects. Expect encrypted advice.
- Remove sampling parameters.
- Limit batch requests to 128,000 output tokens.
- Replay stored conversations through the account that produced them.
- Replace regional endpoints if you use Claude Models on Google Cloud (Google managed).
- Budget for more text and image tokens, and update code that rescales image coordinates.
- Plan capacity without Priority Tier if you have a commitment.